**The `@path` reference syntax in instruction files**

`@` plus a path is how a `CLAUDE.md` or `AGENTS.md` file names another file to load. In a Claude Managed Agents (beta) cloud environment, these two files can load as instructions when the agent uses `read`, and whatever they reference loads as well. A line containing `@docs/setup.md` brings in that file. Chains of references are followed to a depth of five. The path is not confined to the project: it may target any location in the sandbox, and `@/etc/hosts` is one such target.